Who handles fallback when Claude is called on Amazon Bedrock's `bedrock-runtime` endpoint? The client does. Developers on that endpoint use the client-side fallback pattern, because the server-side version is unsupported there. If existing request code sets `fallbacks`, the parameter for server-side fallback, that logic has to move to the client when the code is pointed at `bedrock-runtime`.